# Design note: measuring retrieval and answers separately in a Claude RAG pipeline

**Context.** The Claude Cookbook's Python guide to retrieval augmented generation (RAG), published July 2, 2024, measures the retrieval pipeline and end-to-end performance independently. This note describes how that works for Level 2, Summary Indexing, where each chunk's heading, text and summary are embedded together.

**Retrieval track.** Over 100 evaluation questions, the recorded run reached average precision 0.4533, average recall 0.7142 and average Mean Reciprocal Rank (MRR) 0.7733. Basic RAG had scored 0.43, 0.66 and 0.74 on those metrics. Absolute values will differ in a re-run on current models, since the recording used Claude 3 Haiku for generation and Claude 3.5 Sonnet for judging.

**Answer track.** A judge model reads the pipeline's Generated Answer next to the reference Correct Answer and returns XML shaped as `<content><explanation>...</explanation><is_correct>true|false</is_correct></content>`. In the recorded run, Claude 3.5 Sonnet graded on substance. An answer about creating test cases added details on running the evaluation suite and updating prompts, and it was still marked `true`, because the extras did not contradict the reference and the core steps were present.

**Shared record.** Both tracks end up in one JSON object at `evaluation/json_results/evaluation_results_level_two.json`, written with two-space indentation:

```python
json.dump(
    {
        "name": "Summary Indexing",
        "average_precision": avg_precision,
        "average_recall": avg_recall,
        "average_f1": f1,
        "average_mrr": avg_mrr,
        "end_to_end_accuracy": e2e_accuracy,
    },
    f,
    indent=2,
)
```

The `name` key identifies the technique under test. The four keys that begin with `average_` hold values returned by `evaluate_retrieval`, and `end_to_end_accuracy` holds the value returned by `evaluate_end_to_end`, the stage in which the judge gives its verdicts.